A genomics startup runs agents on Claude Managed Agents (beta) and wants their sandboxes on its own cluster, where its sequencing tools are already installed. The engineer copies the environment definition from an earlier project, with its `networking` rules and `packages` list, and wonders how to adapt those settings for the company's machines.

No adapting is needed, because neither setting applies to an environment of `type: "self_hosted"`. For that type, the whole `config` is one field:

```json
{"type": "self_hosted"}
```

The engineer removes the `networking` and `packages` blocks and uses this bare object as the `config` when creating the environment with `POST /v1/environments`. The request carries the header `anthropic-beta: managed-agents-2026-04-01`, which the SDK adds by itself for `client.beta.environments.*` calls.